**Q: I'm new to administering Claude Tag and have a Linear API key ready. What are the steps to plug it in?**

Open Organization settings > Claude Tag > Claude's connectors (https://claude.ai/admin-settings/claude-tag?access=connectors), click Add, and choose Linear. On the connect form, paste the key into Claude's API key; Allowed websites is already preset to `api.linear.app`. Leave the Linear plugin box selected if it appears. Clicking Connect saves the connector. Be aware before that last click that the first credential you add for a service from this tab turns on in every workspace and channel as soon as it is saved, so decide first whether you want narrower reach.